**Q: I've done plenty of C++ but never touched Zoom's Windows Video SDK. I'm checking that my header folder looks the way it should. What ought to be in there?**

According to the build errors guide in the partner-built Zoom plugin (anthropics/knowledge-work-plugins), the headers of a Zoom Video SDK for Windows project live in `SDK/h/`. The expected layout names four of them, plus a `helpers/` subfolder that contains more `.h` files:

```
h/
├── zoom_video_sdk_api.h
├── zoom_video_sdk_interface.h
├── zoom_video_sdk_delegate_interface.h
├── zoom_sdk_raw_data_def.h
└── helpers/
    └── *.h
```

Both folders go into Visual Studio's Additional Include Directories, as `$(SolutionDir)SDK\h` and `$(SolutionDir)SDK\h\helpers`. The guide also ties `zoom_sdk_raw_data_def.h` to one error: including it fixes `'YUVRawDataI420': undeclared identifier`.